A first-year Spanish teacher knows her school lets her send materials from Claude to MagicSchool, but she is unsure what to type. The listing for the MagicSchool Connector, shown on the Claude marketplace as MagicSchool AI, gives example prompts for three uses.

To save teaching content: "Save this lesson plan to my MagicSchool Resource Library."

To create a reusable classroom resource: "Turn this activity into a MagicSchool resource I can edit and use later."

To import planning materials: "Save these unit planning notes to MagicSchool so I can reuse them with my class."

Each prompt points at new content that she chooses to send, which suits a connector designed to be import-only. After a vocabulary game is drafted, the second prompt fits. The saved item goes into her MagicSchool Resource Library, where she can access and edit it later.